Karim's team annotates every variable in its Python codebase, and a reviewer flagged his agent's prompt list for having no type. He has been tempted to label it a plain list of dicts.

For messages passed to the Anthropic Python SDK's beta tool runner, the helper at `client.beta.messages.tool_runner` that loops through Claude's tool calls, the SDK supplies `BetaMessageParam`. It is imported from `anthropic.types.beta`. The Claude Cookbook compaction tutorial of November 24, 2025, which requires Python 3.11 or higher and SDK 0.74.1 or later, declares its messages in this form:

```python
from anthropic.types.beta import BetaMessageParam

messages: list[BetaMessageParam] = [
    {
        "role": "user",
        "content": "Begin by fetching the first ticket.",
    }
]
```

The entry is still written as a dictionary with `role` and `content` keys. Karim then passes the list to the runner as `messages=messages`, next to `model`, `max_tokens` and `tools`.